# Lab exercise: prepare files for self-hosted Claude Managed Agents

**Goal:** reach the point where the Docker Compose development stack of self-hosted Claude Managed Agents has its files and secrets in place.

**Part 1: obtain the release.** Ask your Anthropic account team for access to the product and the release archive download. If your Claude Console organization already has access, sign in to the Claude Console and switch to it. While there, create a Claude API key, which the server will use for model calls.

**Part 2: equip the machine.** Install the latest Docker Engine with the Compose plugin, so that `docker compose` is available. The older `docker-compose` is not the one to use. Add `openssl` and the `ant` CLI on the machine that runs Docker.

**Part 3: unpack.** Substitute the archive's name, minus `.tar.gz`, and stay in the `compose` directory afterward:

```bash
tar -xzf <archive>.tar.gz && cd <archive>/compose
```

**Part 4: write the secrets.** Compose reads them from `.env` beside `docker-compose.yml`:

```bash
(umask 077; set -C; cat > .env) <<EOF
CMA_PG_USER=cma_server
CMA_PG_PASSWORD=$(openssl rand -hex 32)
ANTHROPIC_API_KEY=sk-ant-...
CMA_SERVER__API_KEY=$(openssl rand -hex 32)
CMA_STORE__CREDENTIALS_ENCRYPTION_KEY=$(openssl rand -base64 32)
EOF
```

Edit the file to put your Claude API key where `sk-ant-...` stands.

**Check your understanding**

1. *Your umask was `027` during Part 3. What now?* That is stricter than `022`, so the binaries lack execute permission for other users and the server container can't start them. Set `022` and extract again.
2. *You ran this lab last week and `.env` is still there. Do you repeat Part 4?* No. Keep the existing file and skip the command.